Planning a film shoot means juggling cast, locations and equipment, and a production tool's scheduling agent on the Claude API makes many tool calls to do it. The developer wants to silence its between-step notes to save time, searches the reply text for them, and finds none.

The model in use may explain this. Some Claude models write progress updates, and the Thinking documentation lists which ones. On those models, the notes an agent writes between tool calls are returned as thinking blocks, so code that inspects only reply text won't see them there.

This matters before adding a no-commentary instruction, because the behavior differs by model. The developer checks whether the model is on that list and reads its migration guidance first. The instruction is then tested on the eval, since commentary can help keep the model on track on long tasks.